The **Setup token** option is one of three ways to get certificates for a Claude Enterprise MCP tunnel. The stack's setup component creates a certificate authority (CA) and a server certificate, then adds the CA with an Owner's token through the tunnel certificate API, which is in beta. The token remains powerful after that work is done: until it's revoked or expires, its holder can add or revoke a CA on the tunnel. A running install has no use for it, so revoke it as soon as setup passes.